To fill a "latest artwork" panel with 50 items, the developer of a sticker-printing shop planned to fetch every design stored for Claude and sort the lot by date. The list endpoint of the Claude Files API makes that unnecessary, because it already orders files newest first.

Page size is the remaining setting. A list request returns 20 files by default, and the `limit` parameter changes that number up to a maximum of 1,000. Setting `limit` to 50 yields the 50 most recent uploads in one request. Without it, a plain Python SDK call brings back the 20 newest:

```python
client = anthropic.Anthropic()
files = client.files.list()
print(files)
```

A full catalog of 5,000 designs can't arrive in a single response, given the 1,000 ceiling. Further pages come from passing the response's `next_page` cursor back as the `page` parameter.